# Worked example: three direct messages to Claude Tag

Three requests reach Claude Tag, Claude's Slack presence, in the same workspace on one afternoon. All three arrive by direct message (DM), and each is handled differently.

**Priya writes one-to-one.** She has connected her Claude account and asks Claude Tag to fix a typo in a repository and open a pull request. The session runs on her account, uses her personal connectors, bills to her seat and is attributed to her. The pull request is the exception, because the Claude GitHub App authors it even from a DM. The app can reach the repository only if it is connected on Priya's own account.

**Marco writes one-to-one.** He is a workspace member, not a Slack guest, and has never connected a Claude account. People in his position can DM Claude Tag for a limited time, and the organization pays. His DM runs as Claude Tag itself, with no personal connectors. It gets the access bundles (sets of connections, repositories, domains and plugins) that a channel Marco created in that workspace would get. A Slack guest without a connected account does not have this option.

**Priya, Marco and Lena start a group DM** and include Claude. A group DM is a Slack conversation among several people, and it works like a channel. Claude Tag uses its own service accounts, and the work bills to the organization. Lena expects a tool that is attached only to her team's channel, but a group DM carries the workspace's and the organization's access, not any one channel's.

Only Priya's one-to-one DM is billed to a seat; the organization pays for the other two.